A customer support director is about to set up her team's first AI agent and is unsure what to settle beforehand. Anthropic's September 29, 2026 article on Asana's human-agent teams offers three pieces of advice. Define the role before creating the agent: consider which jobs agents can do on the team, then write down the agent's purpose, instructions, and the specific jobs it owns, as one would for a new hire's first quarter. Next, scope its access by deciding which projects and documents it can read, which applications it can use, and which actions it can take. Finally, name users and admins separately. Many people can work with the agent, but only a small, named group should govern what it can access and how it behaves.